`slack_channel_id` is the Slack channel that usage originated from in rows of `GET /v1/organizations/analytics/usage_report`, the legacy Claude API usage report for Claude Enterprise organizations, read with a `read:analytics` key. It is populated only when `slack_channel_id` is in `group_by[]`. Even then it is null in three cases: usage outside Slack, some Claude Tag (Claude in Slack) usage that has no channel recorded, and usage recorded before channel attribution was enabled.